**Why a test command with a leading assignment may prompt**

You have Claude Code's Bash sandboxing on with auto-allow, so the majority of sandboxed Bash commands run without asking, yet `FOO=bar npm test` stops for approval. The leading `FOO=bar` explains it. Commands that open by setting a variable belong to the group that auto-allow does not always approve, which means Claude Code may prompt you about them or block them although they are sandboxed.